**The `anthropic-beta` header and the extra error sentence**

The `anthropic-beta` header must carry `thinking-binding-controls-2026-08-01` for the Claude API to accept `prefix_mismatch_behavior`. When a request without it hits the "bound to a different conversation" 400 on a model with preserved thinking, such as `claude-sonnet-5-5`, the message gains this sentence:

```text
That setting requires the `thinking-binding-controls-2026-08-01` value in the `anthropic-beta` header.
```

Seeing the sentence again after you've added the header means the header never got to the API. A proxy or library in between might have removed it.